Thinking block-binding controls consist of `thinking.block_binding` together with `input_transformations`. They are in beta under one name, `thinking-binding-controls-2026-08-01`, on the Claude API, Claude Platform on AWS, Amazon Bedrock and Vertex AI; support on Microsoft Foundry is unconfirmed. Bedrock InvokeModel takes the value in the `anthropic_beta` body field. Claude in Amazon Bedrock takes it in the `anthropic-beta` header, and Vertex AI in the `anthropic-beta` HTTP header:

```
anthropic-beta: thinking-binding-controls-2026-08-01
```